**Two choices to make before creating a CMEK key**

How the key is protected and where it is located are both left to the customer when preparing a Google Cloud KMS key for Claude's customer-managed encryption keys (CMEK). On protection, dropping `--protection-level=hsm` from the gcloud CLI's key creation command yields software protection, although HSM protection has Anthropic's strong recommendation. On location, every Cloud KMS location is allowed, and a customer who wants the lowest latency picks `us-central1` or `us-east5`.